**Claude can read from our status service through Claude Tag, but it needs to submit data too. There's already an allow rule. What do I call in Python?**

Update the existing allow entry so that its methods include `POST`. By default, an allow entry permits only `GET`, `HEAD`, and `OPTIONS`. With the Anthropic Python SDK and the Claude Tag API (beta, Claude Enterprise only), using an Enterprise Admin API key with `write:claude_tag` in `ANTHROPIC_API_KEY`:

```python
client = anthropic.Anthropic()

domain = client.beta.organization.claude_tag.bundles.domains.update(
    "apr_01Tk7mWb4XcQ9dF2yLs8Vn3e",
    bundle_id="capp_011CZkZjLP1cWxj5EtMmdgbq",
    match={"methods": ["GET", "HEAD", "OPTIONS", "POST"]},
)

print(domain.match.methods)
```

The `apr_` value identifies the entry, and the `capp_` value identifies its Bundle. Hosts aren't sent, so they stay unchanged. All four methods appear because the list replaces the stored one, and the `print` call shows the new list.